**Streaming a web-plus-desktop task with Claude Opus 5.6 in Python**

Running one streamed task across a browser and a desktop takes two instances of your own driver classes, one runner, and one loop. The drivers open together, and every pass through the loop hands back a response from `stream.get_final_message()`. So that a call need not wait for the response to finish, pass `run_tools_eagerly=True`. The runner comes from `client.beta.messages.tool_runner`; both toolsets are in beta, and `backend`, `display`, `url_policy`, and `confirm` are objects you define.

```python
messages = [
    {"role": "user", "content": "Type the example.com heading into the open editor."}
]

with (
    MyBrowser(backend, url_policy=url_policy) as browser,
    MyDesktop(display, confirm=confirm) as desktop,
):
    runner = client.beta.messages.tool_runner(
        model="claude-opus-5-6",
        max_tokens=1024,
        tools=[browser, desktop],
        messages=messages,
        stream=True,
        run_tools_eagerly=True,
    )
    for stream in runner:
        print(stream.get_final_message())
```